`budget.max_list_cost.amount` is the field of the Claude API's beta Create Deployment request (`POST /v1/deployments`, part of Managed Agents) that sets the maximum list cost each session created from the deployment may accrue. The value is counted in minor units of the currency, which means cents for USD, so "2500" is $25.00 and "50" is fifty cents. It is an integer decimal string with no leading zeros, at most 19 characters long. The field is a string rather than a number so that float rounding is never applied.

```json
"budget": {
  "type": "limit",
  "max_list_cost": {"amount": "2500", "currency": "USD"}
}
```